An administrator who runs a Claude apps gateway and wants managed settings to reach the Code tab in Claude Desktop can write them in the same form already used under `cli`. The place for them is the `code` key of `managed.policies[]`, which Claude Code 2.1.296 (October 9, 2026) introduced. Switching on gateway mode in Claude Desktop uses this key too, by putting `code` alongside `desktop`.